**Q: We're on Amazon Bedrock and I thought the TypeScript SDK couldn't do Managed Agents there. Am I out of date?**

You are. Support for Claude Managed Agents on Amazon Bedrock was added in version 1.16.0 of the Anthropic TypeScript SDK, released on 2026-12-01. If your project pins an earlier version, upgrade to 1.16.0 or later before building Managed Agents code for Bedrock.

While you update, review your error handling as well, because the same 1.16.0 release added the `storage_not_ready` error code.